Monday standup at Priya's company always includes someone asking why a number moved, and she has rarely had time to dig beforehand. Her workaround is a Sunday night alarm.

A scheduled task in Claude Cowork can write the narrative before standup. Priya either asks Claude to set one up or opens Scheduled in the sidebar. A request looks like this:

```
Set up a scheduled task for every Monday at 7am: run /metrics-review for the prior week, write the narrative and charts to Product/metrics/<week>, and flag anything that moved more than 10% week over week.
```

`/metrics-review` is the metrics analysis skill from the Product Management plugin, which she has customized. Every Monday at 7:00am the task runs it against the prior week's data, isolates the driver, and writes the what-happened-and-why with charts to that week's folder.